Priya's team builds its backend in TypeScript and wants to call Claude through Claude Platform on AWS. An old lockfile pins Anthropic's AWS package at 0.2.0, and she can't find anything in it to connect with.

The AWS SDK package lives in `packages/aws-sdk` of the anthropic-sdk-typescript repository. Its 0.2.0 release, dated 2026-04-01, had a single listed feature: preparing the AWS package. The AWS client for Claude Platform on AWS was added in the next release, 0.3.0, on 2026-05-11.

Priya should therefore move her dependency to 0.3.0 or later, since 0.3.0 is the version that introduced the client she is looking for.